**How do I change or clear a plugin's installation setting for just one target, and see what's set now?**

The Anthropic Python SDK manages these per target through `client.organization.plugins.installation_settings`, where `target` is the last segment of the URL. To change a setting, call `update(target, *, plugin_id, **params)`, which sends POST /v1/organizations/plugins/{plugin_id}/installation_settings/{target} and returns a `PluginInstallationSetting`. Listing and removing look like this:

```python
settings = client.organization.plugins.installation_settings.list(plugin_id)
removed = client.organization.plugins.installation_settings.remove(
    target, plugin_id=plugin_id
)
```

`list(plugin_id, **params)` is a GET on /v1/organizations/plugins/{plugin_id}/installation_settings and returns `SyncPageCursor[PluginInstallationSetting]`. `remove(target, *, plugin_id)` is a DELETE on the `{target}` path and returns a `DeletedPluginInstallationSetting`. In both `update` and `remove`, `plugin_id` must be given as a keyword.